When a host starts a meeting from a macOS app built on the Zoom Meeting SDK, the app needs a token that authorizes the host, and it gets that token through the Zoom REST API token flow. The Zoom plugin for Claude, in the knowledge-work-plugins GitHub repository, names the variable for this token `ZOOM_ZAK` in its macOS Meeting SDK environment variables reference.